**Q: My manager says the Common Room plugin's account plans are built only from CRM fields. Is that true?**

A: No, CRM data is one input among several. In the first step of the `generate-account-plan` command, Claude is told to follow the Common Room plugin's account-research skill to produce a complete account overview. That means pulling every available signal of three kinds: first-party signals, which come from the product; second-party signals, which come from the community; and third-party signals, which indicate intent. Alongside those signals, the command asks for CRM data, scores and RoomieAI research. The plugin is partner-built and is published in Anthropic's anthropics/knowledge-work-plugins GitHub repository.